You are logged in, yet `vault`, `az`, `aws`, or `gcloud` says it has no credentials when Claude Code runs it. On macOS, the symptom for `gcloud` can instead be `gcloud failed to load`. A fresh login changes nothing in either case. What keeps the tool from its saved credentials is a default of Claude Code's Bash sandboxing, which hides them from the shell commands that Claude runs in the sandbox.